`inline-tools-2026-09-15` is the Claude API beta that decides whether two tool changes have a natural append-only form under preserved thinking: editing a tool definition while keeping its name, and a connector that re-lists its tools. Preserved-thinking models (Claude Mythos 5.1 and Sonnet 5.5+ among them) record the set of `tools` in each thinking block's `signature`. Without the beta, neither change has a natural way to leave what was sent untouched. A rename-and-withdraw workaround exists, though it is rarely worth using. Confirm availability on your platform before planning around the beta.